**Why does `claude -p` load my whole setup? Can it start faster?**

By default, a non-interactive `claude -p` run discovers and loads configuration just as an interactive Claude Code session does, and that includes whatever is set up in the working directory or in `~/.claude`.

Add `--bare` to cut startup time. Bare mode skips auto-discovery of these items:

* hooks
* skills
* custom commands
* subagents
* MCP servers
* auto memory
* CLAUDE.md

```bash
claude --bare -p "Summarize README.md" --allowedTools "Read"
```

Set `ANTHROPIC_API_KEY` before running this, since bare mode doesn't use your subscription login. If the run depends on hooks, leave `--bare` off, because hooks don't run in bare mode.